Prefix check preparation for Claude Opus 5.6 has five steps. The check rejects changes to `system`, `tools`, or messages before a returned thinking block.

1. Find where the code edits earlier turns.
2. Replace each edit with its append-only pattern.
3. Send every thinking block back in its original position.
4. Pin MCP tool lists (beta) if the MCP connector is used.
5. Run the prefix check test on Claude Opus 5.6.

Testing can begin on Claude Opus 5.5, although that run leaves out progress updates and MCP tool lists.